Customers keep phoning a landscaper to ask things she thought her website covered, and some are dialing an old number. She wants a way to judge the writing itself.

The seo-ai-visibility skill in Anthropic's Small Business plugin has an audit checklist with five content checks. The first asks whether each page answers a question a customer would actually type or ask out loud. The second asks whether price range, service area, hours and what is included are stated plainly or buried in marketing prose. The third looks for anything contradicted elsewhere on the site, and the checklist calls two different phone numbers "common and costly." The fourth looks for out-of-date prices, staff, service areas or copyright year. The fifth asks whether each real service has a page, or one page lists everything.

Her old number falls under the third check if both numbers appear.